**Q: RFQ has price breaks, several parts, different due dates. How does Claude for Manufacturing record that?**

As one inquiry with the customer's structure preserved. The plugin's `customer-inquiry-intake` skill, which extracts a request for quote (RFQ) into a consistent intake form, gives Claude two rules here.

First, a quantity given as a range or with price breaks is captured as that structure. The skill says never to average it, so the form carries the breaks the customer asked about and not a single blended number.

Second, an RFQ covering multiple parts with different dates is recorded as one inquiry with multiple line items. Each line carries its own delivery date.